**Q: I'm mapping a directory group to an Anthropic-managed seat tier in Claude for Government for the first time. That only affects people in the group, doesn't it?**

Not necessarily. Members who are already on that Anthropic-managed seat tier and who are not in a mapped group may be moved to a different seat tier when a group is first mapped to it. Claude for Government release 2026.11.04.1 changed the Admin Console's confirmation for adding a group mapping to warn about this, and to give the group's size as "this group has N members". Before you confirm, check who is on the tier without belonging to a mapped group.